A catering company is retiring an old menu-costing plugin, and Grace has been asking employees one by one to uninstall it from Claude Desktop on 3P.

She can handle it centrally through the plugin marketplace, the `marketplace.json` catalog that lists the company's plugins. In Claude Desktop 19.28495.1 or later, she withdraws one plugin by taking it out of `marketplace.json`. Once a device fetches the new file, sessions in the Claude tab stop loading the plugin, and they load it again if she lists it again. A plugin taken out earlier, while a device ran an older version, stops loading when the device updates to that version.

If Grace wants the entire catalog gone, she deletes the marketplace's entry from the configuration. Claude Desktop then unregisters the marketplace and uninstalls its plugins on the next sync.